Luis coordinates quotes for a contract manufacturer and needs four answers from a busy buyer by the afternoon. Past attempts, where he sent terse lists like "material, qty, rev, date," sat unanswered.

The customer-inquiry-intake skill in the Claude for Manufacturing plugin drafts the questions differently. In Step 5, Claude writes one clear list as an email the estimator can send. The questions come in the order a person would ask them, with enough context that the customer can answer without opening the file again. The skill's reasoning is that a bulleted list of field names is a to-do list, while a short note is what gets the answer back today.

The skill drafts the text and sends nothing to the customer. The estimator sends the email.